A freelance backend developer shortens the tunnel agent's start command while tidying his Compose file. Afterwards every request through the tunnel comes back as a 503.

The part he removed was `--url`. The `/create-docker-mcp-tunnel` command in the mcp-tunnels plugin sets up an Anthropic MCP tunnel with manually supplied credentials, and in that flow cloudflared, the outbound-only tunnel agent, must be run like this in `docker-compose.yaml`:

```yaml
    command: tunnel --no-autoupdate run --url http://localhost:8080
```

The flag `--url http://localhost:8080` is required in the manual flow because no ingress rules are pushed server-side. Without it, cloudflared has no local target and returns 503 for every request. Port 8080 is where mcp-proxy listens, and the cloudflared service also needs `network_mode: "service:mcp-proxy"` so that `localhost` reaches the proxy. After restoring the line, he runs `docker compose up -d`.